Scoping a release or a quarter, negotiating with stakeholders over what fits and forcing a prioritization conversation call for the same framework in the roadmap-update skill of the Product Management plugin (anthropics/knowledge-work-plugins). Non-negotiable commitments, whose absence makes the roadmap a failure, go under Must have. Important, expected work that delivery can survive without goes under Should have. Desirable but clearly lower-priority work, taken on only if capacity allows, is Could have. Work explicitly out of scope for the period is still listed, for clarity, as Won't have. The framework is called MoSCoW.